# Annotated Runtime Code for a Conversational Managed Agent (Python)

Each invocation of a conversational or Outcome agent on Claude Managed Agents starts a session, one run of an existing agent in an existing environment. Method names below are written without their client prefix.

```python
session = sessions.create(
    agent=AGENT_ID,
    environment_id=ENV_ID,
    async_tools={"type": "enabled"},
    resources=[...],
    vault_ids=[...],
)
print(f"https://platform.claude.com/workspaces/default/agents/sessions/{session.id}")
```

**Where the IDs come from.** `AGENT_ID` and `ENV_ID` are read from config or environment variables. They were produced during setup, when definition files were synced with `ant apply` and the IDs were written to `claude-lock.json`.

**What is deliberately absent.** There is no `agents.create()` here. Placing it beside `sessions.create()` unguarded yields a new agent on every run, the mistake seen most often. A single-file script that needs both wraps the creation step in `if not os.getenv("AGENT_ID"):`.

**The printed link.** It opens the session live in Console. Replace `default` with your workspace slug.

**What the call validates.** If the environment uses `limited` networking and that blocks a host of one of the agent's MCP servers, the call fails with a 400. Two problems slip through and appear only on first use: a wrong credential, and a blocked host reached solely from the sandbox at run time.

**The probe that covers the gap.** For a job that depends on MCP servers, credentials or locked-down hosts, send one cheap turn first, for example "Confirm you can reach <service> and list 1-2 items; don't start the task", and check the reply before the real work begins. A job without external dependencies skips this step.

**Ordering.** Open the event stream before sending the kickoff message, then loop over events until `session.status_terminated`, or `session.status_idle` with a `stop_reason` other than `requires_action`.